**Running several plugin scripts from one command**

Complex plugin work with many steps can be gathered into one Claude Code command that runs the plugin's scripts one after another. Anthropic's example sets `allowed-tools: Bash(*)`, calls `build.sh`, `validate.sh` and `test.sh` from the plugin's `scripts` folder, and asks for a report on build status, validation results, test results and recommended next steps. Its first step reads:

```markdown
Build: !`bash ${CLAUDE_PLUGIN_ROOT}/scripts/build.sh`
```

The command-development skill of the plugin-dev plugin calls this Pattern 3, "Multi-Script Workflow".